Access is the requirement when the skills you want sit in a private GitHub repository. A Claude Managed Agents (beta) session mounts it with a personal access token, just as it would for any other repository mount, and that token has to be able to reach the repository. You supply it on the `github_repository` resource in `authorization_token`, which is `AuthorizationToken` in the C# and Go SDKs and `authorizationToken` in the Java and PHP SDKs.